Asking Claude for a full deck or a complete design draws down more of a plan's usage limit than sending a typical message. That is because this kind of work is counted against plan limits like anything else done with Claude, and larger requests use more. Anthropic applies the rule to artifacts, including those produced with Claude Slides, Claude Docs, and Claude Design.